**Finding out why a Claude Desktop SSH session failed**

Suppose a remote session in Claude Desktop has stopped, or never connected, and the error offers no instructions, or the same error returns after you did what it said. You then need a search term for the SSH troubleshooting page. Two pieces of text work: the title of the error, and the short reason that follows `Connection failed:`. Write `<host>` in place of any machine name the error contains. This lookup comes second, because instructions inside the message itself take priority.